Tomasz, a freelance backend engineer, likes to read through an add-on's code before relying on it. He picks up one that lets an agent phone him, goes looking for the implementation, and finds nothing to read. He also wonders whether adding it to Claude is the only setup step.

The explanation is in the Claude marketplace listing for CallMeMCP Phone: "Hosted MCP at callmemcp.com, no code in this plugin." The MCP tools that place calls and send texts are hosted at callmemcp.com, and the plugin connects to them there, so it carries no code of its own. Adding the plugin is also not enough. The listing says it needs the /call-me app from callmemcp.com, so Tomasz has two things to do: add CallMeMCP Phone to Claude, and get the /call-me app from that site.